# Decision guide: can my project run the Anthropic SDK for TypeScript?

The Anthropic SDK for TypeScript is the library for reaching the Claude API from server-side applications written in TypeScript or JavaScript. Whether it fits a project depends on the runtime, meaning the environment in which the code executes. Node.js is one supported choice, and this guide covers the alternatives to it.

| Where the code will run | Supported? | Condition |
|---|---|---|
| Deno | Yes | v1.28.0 or higher |
| Bun | Yes | 1.0 or later |
| Nitro | Yes | v2.6 or greater |
| Cloudflare Workers | Yes | No version listed |
| Vercel Edge Runtime | Yes | No version listed |
| Web browser | Off by default | Set `dangerouslyAllowBrowser` to `true` |
| React Native | No | Not supported at this time |

**If you deploy to Cloudflare Workers or the Vercel Edge Runtime,** the SDK supports both.

**If you use Deno, Bun or Nitro,** compare your installed version with the minimum in the table before you start.

**If you want to call Claude from a web page,** weigh the risk first. Browser use is disabled by default so that your secret API credentials are not exposed. The SDK runs in a browser only when you opt in by explicitly setting `dangerouslyAllowBrowser` to `true`.

**If you are building a React Native app,** the SDK does not support that environment at this time. Developers who want another runtime are invited to open or upvote an issue on the SDK's repository.